**Structural faults and rendering faults in pitch-deck validation**

The pitch-deck skill in Anthropic's anthropics/financial-services repository validates filled PowerPoint templates with LibreOffice, and it separates the faults that this method can reveal from those it cannot. The slide images used for inspection come from two commands:

```bash
soffice --headless --convert-to pdf presentation.pptx
pdftoppm -jpeg -r 150 presentation.pdf slide
```

**Faults that validation catches.** These are structural: missing content, broken tables and retained placeholder formatting. Two of them correspond to the skill's rules for building slides. Tables must be actual PowerPoint table objects and never pipe- or tab-separated text, and arrows and shapes must likewise be PowerPoint objects. Colored instruction boxes in a template indicate what to create rather than how it should look, so the skill has Claude delete them and put properly formatted content in their place, adding the content first and matching the template style second.

**Faults that validation misses.** Font substitution, subtle alignment shifts and gradient problems go undetected. The skill explains that LibreOffice does not render PowerPoint files accurately: it mangles fonts, gradients, shape positions, text wrapping and some table formatting. A slide that passes in LibreOffice may therefore still have issues when opened in Microsoft PowerPoint.

Because of this second group, the skill requires Claude to attach a fixed notice each time it delivers output:

> "This file was validated using LibreOffice. Please review in Microsoft PowerPoint before distribution, as rendering differences may exist."